**Q: I'm just starting with MCP. Is there an official library, or do I have to implement the protocol from scratch?**

You don't need to start from scratch. The Model Context Protocol (MCP) provides official software development kits (SDKs), and they cover both sides of a connection. You can use one to build an MCP server, which exposes tools, resources, and prompts, or to build an MCP client, which is an application that connects to MCP servers. The official SDKs exist for several languages, among them TypeScript, Python, Go and Java. Pick the one for the language you work in, then visit its SDK page for installation instructions, documentation, and examples.